# Code review: summarizing library decisions in Python

This Python function summarizes one `org_library_submission_resolved` activity, parsed as a dictionary from the Compliance API endpoint `GET /v1/compliance/activities`. The activity reports the outcome of a member's skill or plugin submission to the organization library.

```python
def summarize(activity):
    groups = activity.get("installation_preference_group_ids") or []
    return {
        "visible_to": "groups" if groups else "organization",
        "install": activity["installation_preference"],
        "self_published": not activity.get("reviewed_by_user_id"),
        "attested": bool(activity.get("attestations")),
    }
```

**`visible_to`.** Read `audience` directly. It is "organization" when the whole organization can see the entry and "groups" when only the groups in `installation_preference_group_ids` can. That list holds the groups chosen to receive the entry at its installation preference, and it limits visibility only when `audience` is "groups". The list is empty on a denial or when no groups were chosen, so this code would label a denial as organization-wide. The real `audience` is "unspecified" on a denial, and on an accepted update that kept the existing entry's audience.

**`install`.** The field is optional, so use `.get`. Its values are "available", "auto_install" and "required". It is unset on a denial, and when an update to an existing entry was accepted without one.

**`self_published`.** A missing `reviewed_by_user_id` has two causes: acceptance without review (`publish_policy` "open"), or a reviewer whose account had been deleted when the record was written. Test `publish_policy` instead, and add `submitted_by_user_id` to name the submitting member.

**`attested`.** The `attestations` array lists legal attestations given with the decision, for example "safe_for_phi". It is empty when none were given, and also on a second accepted record, so a later record must not overwrite an earlier value.